`name` is the plugin identifier in a Claude Code plugin manifest, the `plugin.json` file in a plugin's `.claude-plugin/` directory. The value can't be empty, and it can't contain spaces, `@`, `:`, path separators, control characters, or bidirectional-formatting characters. Write it in kebab-case. Claude Code uses the value as the namespace for every component the plugin provides. With the manifest below, an agent called `reviewer` shows up as `deploy-tools:reviewer`.

```json
{
  "name": "deploy-tools"
}
```